Clean machines are where a developer should check the entitlement prompts and privacy prompts of a macOS app built on the Zoom Video SDK. This advice appears as one of two important notes, beside a note on keeping app-level session state management explicit, in the macOS Video SDK overview. That overview is a platform skill of the Zoom plugin for Claude, a partner-built plugin hosted in the GitHub repository anthropics/knowledge-work-plugins.